**Q: Backend script, my own Zoom account only. Which auth, and do I get a refresh token?**

Use Server-to-Server (S2S) OAuth, and no, there is no refresh. That is the guidance of the `zoom-oauth` skill in the partner-built Zoom plugin in Anthropic's knowledge-work-plugins repository for automating Zoom tasks on your own account. The flow uses the `account_credentials` grant type and needs your Account ID along with the Client ID and Client Secret. The token it issues lasts 1 hour, and when it expires you request a new token instead of refreshing. The skill's production pattern, `examples/s2s-oauth-redis.md`, caches the token in Redis. It suggests reading `concepts/oauth-flows.md` first, then that example, then `concepts/token-lifecycle.md`.